A click position returned by the Claude 4.6 family or Claude Opus 4.7 for a resized screenshot refers to the specified display resolution, not to the real screen. Before the click is executed, the developer has to convert it. With a screen of `screen_w` by `screen_h` and an image sent at `display_w` by `display_h`, Anthropic's example for the horizontal axis is:

```python
scale_x = screen_w / display_w
screen_x = int(api_returned_x * scale_x)
```

The vertical axis works the same way with `screen_h / display_h`. Anthropic's computer use guide of May 13, 2026 calls this step coordinate scaling.